**Q: Auto mode in Claude Code showed me a notice about billed classifier requests, and the wording looks different from before. Should I care?**

You should, because the new wording is a warning. Auto mode has a notice about falling back to billed classifier requests. Claude Code 2.1.327 (November 17, 2026) changed that notice to say that an upcoming release removes the fallback. After the removal, each action that the fallback would have checked will be asked about or denied.

The 2.1.327 change was to the notice's text, and it announced the removal as something for a later release. If your sessions show this notice, expect questions or denials for those actions once the fallback is gone.